**Questions and answers about the Meta Ads Skills - Automations.app listing**

*What kind of product is Meta Ads Skills - Automations.app?*
It is a plugin offered in the Claude marketplace, where its page carries an "Add to Claude" button. Inside are twelve AI agent skills for cross-platform Meta advertising.

*Did Anthropic build it?*
The maker named on the listing is Automations.app.

*What does the Verified label on the plugin mean?*
Verified is the plugin's developer tier. Plugins with that tier come from developers whose identity Anthropic has verified, and here that developer is Automations.app.

*Under which marketplace categories does it appear?*
There are two: Marketing and APIs.

*Which topics do the twelve skills span?*
The description names eight areas:

1. Business Portfolio
2. Facebook and Instagram placements
3. Creative QA, short for quality assurance
4. Meta Pixel and Conversions API
5. Catalog ads
6. Lead quality
7. Attribution
8. Experiments

*How are the skills named?*
Skills shown under "What's included" begin with `meta-ads-`, followed by words for the job. Examples are `meta-ads-catalog-ads`, `meta-ads-creative-placement-qa`, `meta-ads-attribution-reconciliation` and `meta-ads-ab-test-design`, which line up with the catalog ads, creative QA, attribution and experiments areas.

*Is the plugin about a single Meta platform?*
No. Its description calls the advertising it supports cross-platform, and the placements it names are on both Facebook and Instagram.